A pause from risk detection, the feature that reviews agent sessions for risks in self-hosted Claude Managed Agents, has three effects on the agent. It stops all of the agent's running sessions, it blocks new sessions, and it ends the sandboxes of all its sessions. The agent can be resumed, but resuming doesn't bring the sandboxes back.